**Q: I was under the impression that fallback credit pays me back for the refused call, including the server tools it ran. Is that right?**

That isn't what it covers. Fallback credit, a Claude Platform beta (`fallback-credit-2026-07-01`), doesn't refund the refusal, and it doesn't refund server tools that ran before the refusal. Its effect is on the retry: tokens that the refused request read from its cache are billed at the fallback model's cache read price instead of its write price. Also budget for any partial response that you send back on the retry, since it is billed as normal input. Whether a given refusal is billed at all falls under refusals and fallback pricing.